Does a team have to leave Microsoft's platform, or change Claude models, to have Claude examine an uploaded picture? Neither step is required. The team sends the picture in a Messages API request to whichever Claude model it uses, because image input, which Claude Platform calls vision, is available for all models through the Messages API on Microsoft Foundry.